`installed_at_customer` is one of the five containment locations in the NCR (nonconformance report) contract of the claude-for-manufacturing plugin in anthropics/claude-plugins-official. Containment records where suspect parts physically are. In the contract's sample NCR, which uses made-up data, this location has a quantity of zero and is marked unchecked:

```yaml
- { location: installed_at_customer, qty: 0, uom: each, checked: false, action: "Ask Example Aerospace whether any of the 120 have been installed.", urgency: immediate, owner: null, customer: "Example Aerospace", source_ref: "not verifiable from our records" }
```

Nobody knows whether parts are installed, so the entry states that instead of being dropped from the list.